# Decision guide: server-side or SDK-side refusal fallbacks in Ruby

A refusal fallback sends a refused request on to a different model. On the Claude API nothing of the kind happens unless you ask for it: with no fallback configured, the refusal ends the request. For that reason, new code targeting Claude Fable 5.2 (`claude-fable-5-2`) should opt in from the start. The Anthropic Ruby SDK offers two routes, both on the beta messages call, and the provider decides which one fits.

**If the provider supports server-side fallbacks,** use them. Call `client.beta.messages.create`, enable the beta `server-side-fallback-2026-07-01`, and list the backup model in a parameter such as `fallbacks: [{model: "claude-opus-4-8"}]`.

**If the provider lacks server-side support,** let the SDK perform the retry. Omit `fallbacks`, and build the client with `Anthropic::BetaRefusalFallbackMiddleware`, giving it the model ID as that provider spells it. This route also needs a state object: one `Anthropic::BetaFallbackState.new` for each conversation, handed to every `client.beta.messages` call in that conversation through `request_options`.

```ruby
client = Anthropic::Client.new(
  middleware: [Anthropic::BetaRefusalFallbackMiddleware.new([{model: provider_fallback_model_id}])]
)

state = Anthropic::BetaFallbackState.new # one per conversation

message = client.beta.messages.create(
  model: provider_model_id,
  max_tokens: 16000,
  messages: [{ role: "user", content: question }],
  request_options: {fallback_state: state}
)
```

| | Server-side | SDK middleware |
|---|---|---|
| Where it is configured | `fallbacks:` on the request | `middleware:` on the client |
| Also needed | beta header `server-side-fallback-2026-07-01` | a `BetaFallbackState` per conversation |
| `fallbacks` sent? | yes | no |